A long history resent ahead of a summary looks as if it would undo the savings of compaction. For an async tool call still running at a `compaction` block on the Claude API (threshold compaction, beta, `compact_20260112` edit), it doesn't, as long as the block holds a summary. Claude gets the call plus its newest result, and those two items are the only kept ones in the input token count. Later results for the call are accepted in both cases, with a summary and without one.